**I'm wrapping session creation in an internal helper for my team. Can callers skip the spend cap and bolt it on later through an update?**

That path fails. In Claude Managed Agents (beta), a session budget can only be attached when the session is created, through the `budget` field of the create call. Adding one to an existing session that has none is rejected with a 400 error.

If there's any chance a caller will want a cap, have the helper pass `budget` up front. Doing so doesn't lock anyone in, because a budgeted session's cap can be changed or removed at any time. When changing it, the new value must be strictly greater than the list cost (spend at public list rates) that the session has already consumed.